**We want signed commits from Claude Code sessions on our own runners. I assumed that meant generating a key and mounting it in the container. Is that right?**

You don't need to supply the signing key. Start the self-hosted runner (part of Claude Code self-hosted environments, in public beta on Team and Enterprise plans) with `--configure-git`, and it sets up SSH-format signing for commits and tags. Signing goes through a shim that the runner manages, which signs each commit via Anthropic's signing service with the session's own credentials. The signatures can be verified on GitHub against Anthropic's published SSH signing key.

Check the git version in your image first. Commit signing needs git 2.34 or later, and the runner tests for this at startup and exits with an error when git is older.